**How a steady Claude chat keeps its old turns cached past five minutes**

A conversation can run for half an hour with a message every couple of minutes and still read its early turns from the cache. Every request that lands within 5 minutes reads the formerly marked blocks and refreshes their lifetime, even though those blocks have lost their marker. The lookup is automatic and picks the longest sequence of blocks cached so far. This behavior lets a developer using prompt caching in the Claude Messages API move the `cache_control` marker to the latest message on each turn.